**Decision guide: which conclusions the 2026-10-08 single-agent-loop-kit example run can support**

The run recorded in `examples/support-desk/example-run/` of Anthropic's `anthropics/single-agent-loop-kit` repository compared the fictional Tamberwick Home support desk before and after its returns subagent was folded into the main agent. Its README lists what the run leaves unproven. Check a question against these cases before citing the run.

**If the decision turns on one task,** the evidence is thin. With two reps per variant, a single flip moves that task by half. The README's advice is three or more reps in that situation.

**If the question is about any change other than the returns fold,** this run has nothing on it. Only that one change was made. The remaining worklist items were not run, and neither was `single_loop/`, the version of the agent as a single loop. The as-tool change, in which a subagent is called as a tool, was run later and on its own, and it is recorded in `as-tool/`.

**If the question is whether forbidden returns are refused,** look at the unit test in the diff. The eval never attempted a return that the policy forbids, so the refusal now built into `create_return` is proven by that test and not by the run.

**If the question is whether the returns skill earns its place,** there is no evidence here. The check with and without the skill was not finished.

**If the question concerns `account` followed by `returns`,** the run did not cover it. That chain appears in the example's synthetic production traces, but no eval task exercised it, and the kit had no such check then. The kit now has `chain_coverage.py`, and t13 was added for the chain, along with six further tasks that watch for other breaks.